**Our request with `display: "updates"` worked until we ported it to Amazon Bedrock (bedrock-runtime). Now it's `invalid_request_error`. Did the value get renamed?**

The value hasn't changed, and the likely cause is that the beta got lost in the port. Thinking `display: "updates"` returns the text of progress updates, the notes that supported models such as Claude Opus 5.5 write between tool calls. It is accepted only with the `thinking-display-updates-2026-08-18` beta. When the beta is missing, the request fails with the same 400 `invalid_request_error` that an unknown value gets, which is why the error looks like a bad name.

On Amazon Bedrock (bedrock-runtime), the beta goes in the request body, in the `anthropic_beta` array:

```json
"anthropic_beta": ["thinking-display-updates-2026-08-18"]
```